Follow-up work on a Security posture control starts with knowing that someone marked it Failed. The alert should ignore automatic changes, because an attestation that ends by itself (`lapsed`) still shows its old status in the Compliance API Activity Feed. In your SIEM (security information and event management system), exclude the `system_actor` actor type and look for attestation activities whose `status` is `control_failed`:

```sql
type == "org_security_control_attestation_updated"
AND status == "control_failed"
AND actor.type != "system_actor"
```